Commercial counsel at a media company dislikes reviews that list issues and then stop. After a triage, he wants his options laid out while the choice stays with him.

The nda-review skill in the commercial-legal plugin of Anthropic's claude-for-legal repository tells Claude to end with a next-steps decision tree, a set of options for what to do next, following the `## Outputs` heading in the plugin's CLAUDE.md. There are five default branches: draft the X, escalate, get more facts, watch and wait, and something else. The skill calls them "a starting point, not a lock-in" and directs Claude to customize the options to what the triage just produced. It also fixes who chooses: "The tree is the output; the lawyer picks."